**Handing a Claude Code plugin to a few specific people**

Suppose an author wants two colleagues to try a Claude Code plugin and has nothing set up except the plugin folder. Sending the folder itself or a `.zip` of it is enough, and the colleagues load it themselves. Two limits apply: installation reaches only the people who were sent the files, and later changes do not arrive automatically because each person runs the copy they received. This is distribution with no marketplace, meaning the plugin appears in no JSON catalog of plugins.